**`SessionStart` hook with the `compact` matcher (Claude Code)**

A `SessionStart` hook whose matcher is `compact` runs after every compaction in Claude Code. Hooks are user-defined shell commands that Claude Code runs at specific points in its lifecycle. Compaction is the step that summarizes the conversation to free space once Claude's context window fills up, and it can lose important details. Claude Code adds the plain text that the hook command writes to stdout to Claude's context, so whatever the command prints is re-injected each time the conversation has been compacted.